**Q: Our TRES Ledger Reconciliation has a Roll Forward Reconciliation tab with some non-zero numbers, and I'm wondering if one wallet is behind most of them. Will Claude look at that?**

A: Yes, checking for that kind of concentration is part of the checklist. On the Roll Forward Reconciliation tab, the column to read is "Historical Close - Expected Close". A non-zero value means the roll-forward does not balance for that wallet and asset combination. The playbook in the TRES Finance plugin's `tres-report-analyzer` skill tells Claude to report how many balance IDs pass versus fail, list the top 5 largest discrepancies, and say whether they cluster on specific wallets or platforms.